Claude Code managed settings on a computer take one of three forms: a `managed-settings.json` file, an MDM profile on macOS, or a registry policy on Windows. They outrank Enterprise Admin Console settings in a Claude Desktop third-party (3P) organization. Two things don't count as managed settings here. One is the configuration profile deployed for Claude Desktop. The other is a registry policy under `HKCU`; when the developer signs in to the organization from Claude Code, the sign-in replaces that policy's settings, apart from its retention period, `cleanupPeriodDays`.